**Removing a pending organization invitation with the Claude API**

An invitation to an organization that is still pending can be removed through Anthropic's Claude API. The caller sends a DELETE request to `/v1/organizations/invites/{invite_id}`, with the invite's ID in place of `{invite_id}`. Anthropic describes the endpoint as applying to pending invites. Its name is Delete Invite, one of the four operations of the organization Invites resource.